**Q: DoD tenant, managed MCP server in Claude Desktop on 3P. What goes in `oauth`?**

Configure it to sign in through the system browser, because OS broker sign-in for managed MCP servers works with commercial and Microsoft 365 GCC tenants only. For a DoD or GCC High tenant, set `authorizationServer` in the entry's `oauth` object to this value, using your own tenant ID:

```
["https://login.microsoftonline.us/TENANT_ID/v2.0"]
```

Set `clientId` and `scope` alongside it, and leave both `tenantId` and `authFlow` unset. Register the loopback redirect URI as well. If sign-in fails with Microsoft Entra error `AADSTS9010010`, look at omitting the resource parameter. A Conditional Access policy that requires a compliant or managed device is satisfied only when the browser is integrated with device identity.